**monday.com connector: tools for reading and finding information**

The monday.com connector in the Claude marketplace includes these tools for reading and finding information:

- `get_board_items`
- `get_board_and_project_status_insights`
- `get_updates`
- `list_users_and_teams`
- `list_automations`
- `get_user_context`
- `search`
- `get_monday_knowledge`

Five of these eight names start with `get_`, two start with `list_`, and `search` has no prefix. They sit among the 24 tools shown in the monday.com listing.